Two different needs lead to two different Anthropic references during Claude API cost work. Someone who wants a worked example that runs from beginning to end opens `https://platform.claude.com/cookbook/cost-optimization-cost-optimization`, the cookbook named "Cost optimization on the Claude API". Someone who needs every parameter and the response schema of a Claude Platform usage or cost report follows the links to the API reference pages from the Usage and Cost Analytics API docs.